**I've used eDiscovery platforms for years and want specifics. What does the Epiq Discover plugin give Claude for pulling documents, analysing data and reporting?**

The Epiq Discover listing in the Claude marketplace includes seven tools for documents, analysis and reports:

```
get_document
get_document_history
download_document
analyze_domains
assess_data
export_data_assessment
generate_report
```

The first three concern individual documents; the listed capabilities include retrieval of metadata, text and markup, along with document history. The other four line up with the capabilities for email-domain analysis and flagging, Early Data Assessment and reports. Whichever tool is called, it runs as the authenticated user, and the results are scoped to that user's permissions.